Automated penetration testing is one of the controls that Anthropic recommends in "Preparing your security program for AI-accelerated offense," under the recommendation "Find bugs before you ship them." Anthropic advises adding it to the continuous delivery pipeline. The reasoning it gives is that an organization can run against its staging environment the same scanning that attackers will run against its production systems, which fits the article's aim of testing security well before code reaches production.